**What do we need for HIPAA readiness, and would it affect Enterprise Frontier Safeguards on Google Cloud?**

HIPAA readiness requires a Business Associate Agreement (BAA) with Anthropic, and that agreement limits where you can use Enterprise Frontier Safeguards (EFS, in beta). With a BAA with Anthropic, EFS is not currently available on Claude Models on Google Cloud (Google managed). The same limit applies to Amazon Bedrock.

If your company already uses EFS on either of those two platforms, ask your Anthropic account team before you turn on HIPAA readiness. An organization on Claude Platform that carries the no-PHI record, Anthropic's record that it doesn't process protected health information, can't turn on HIPAA readiness at all.